**Q: How do I remove a custom skill I uploaded to Claude? Reversible?**

Deletion happens in the skill's detail view:

1. Navigate to Customize > Skills.
2. Find the skill in your list and click it to view the details.
3. Disable it with the toggle in the upper right corner.
4. Click the "..." button next to the toggle and select "Delete."
5. Click "Delete" in the confirmation prompt.

If you change your mind, you can add the skill again by re-uploading the file. The same "..." menu has a "Download" option, which saves a copy of a custom skill in case you no longer have the original.